"Tell me when important stuff comes in," types Ravi, a clinic office assistant trying Anthropic's email-agent demo on his own machine. The request names no sender and no action.

The demo's listener-creator skill gives Claude steps for a request like this. A listener is a TypeScript file that reacts to email events. The skill tells Claude to:

1. Ask clarifying questions if the intent is unclear: who the sender is, what keywords apply, what action should happen, and how urgent it is.
2. Choose the event type, usually `email_received`.
3. Create the TypeScript file in `agent/custom_scripts/listeners/` with the Write tool, including proper imports, a descriptive config, a handler with early filtering, and appropriate context method calls.
4. Return a listener reference in `[listener:filename.ts]` notation.
5. Confirm with the user that the listener matches their intent.

Ravi's vague wording calls for the clarifying questions first.